Getting ready for a meeting with a client, taking care of the follow-up, and compiling a brief are the tasks that one Claude plugin is described as handling. Per its listing, the material for those briefs comes from tools the user already has in use. The plugin is one of the entries on the Claude marketplace's Plugins page, at claude.com/marketplace/plugins.